**Blocking and hiding a Claude Code plugin across an organization**

An administrator may want a particular plugin unavailable to everyone, at any settings scope, and also absent from what users see in the marketplace listing. Claude Code handles both with one line in managed settings, the policy that every machine in the organization reads. The administrator names the plugin under `enabledPlugins` and sets it to `false`:

```json
{ "enabledPlugins": { "code-formatter@your-marketplace": false } }
```